A developer who holds an Amazon Bedrock bearer token and wants to call Claude on the `bedrock-mantle` endpoint doesn't have to adopt a dedicated Bedrock client. The token can be supplied where an API key would go, and the base URL can be set to `https://bedrock-mantle.{region}.api.aws/anthropic`. Those two options, `api_key` and `base_url` in Python, belong to the standard `Anthropic` client. SigV4 signing isn't available this way. Here `token` is the bearer token and the model is Claude Opus 5.5.

```python
from anthropic import Anthropic

client = Anthropic(
    api_key=token,
    base_url="https://bedrock-mantle.us-east-1.api.aws/anthropic",
)

message = client.messages.create(
    model="anthropic.claude-opus-5-5",
    max_tokens=1024,
    messages=[{"role": "user", "content": "Hello, Claude"}],
)
```